Upstream MCP servers are the destinations of an MCP tunnel on Claude Platform (research preview). Each one is an MCP server running in your private network, and the proxy, Anthropic's routing component in your deployment, routes requests to it by hostname. Every upstream is exposed as one subdomain under your tunnel domain. You may also see the shorter "upstream", or "routed MCP server" and "tunneled MCP server".